**Q: I assume Dolly, the Claude-powered teaching platform, was started by career software engineers who'd never run a classroom. Is that so?**

No, Dolly's founding team were former teachers. Anthropic's Dolly case study says they left the classroom for software engineering roles because of the frustrations of the job, notably the repetitive administrative burden that drives talented educators away from the profession. They had experienced that burden firsthand before building a platform that uses Claude in Amazon Bedrock to grade assignments, generate lesson content and create progress reports for UK teachers. Owen Morgan is Dolly's co-founder and CTO.